An agency that builds booking bots for clients in several languages wants one cheat sheet for refusing a tool call from inside the loop. In the Claude API's SDK tool runner (beta), this is a take-over: your code sends the assistant message and a `tool_result` for every call itself. Each SDK names the method differently, and the effect differs too.

| SDK | Method | Stops the function? |
|---|---|---|
| TypeScript | `runner.pushMessages` | Only with a `tool_result` for every call |
| PHP | `$runner->pushMessages` | Only with a `tool_result` for every call |
| Java | `runner.setNextParams` | Yes |
| Ruby | `runner.feed_messages` | Yes, but `max_iterations` skips those turns |
| Python | `runner.append_messages` | No |
| C# | `runner.PushMessages` | No |
| Go | None: `AppendMessages` does not take over | No |

For Python, C# and Go, the sheet should say to put the check inside the tool's function and return a "user declined" result.